A sales rep likes to reread her own recorded Zoom Phone calls as transcripts before follow-ups. Her coach wants the same tool extended so he can review the whole team's recordings.

Two classic OAuth scopes cover these cases in the Zoom plugin's classic scopes reference (oauth skill, `partner-built/zoom-plugin` in `anthropics/knowledge-work-plugins`). The rep's version fits `phone_recording:read`, which lets an app view the user's own call recording information. Its APIs are Get user's recordings, Get recording by call ID, Download a phone recording and Download a phone recording transcript. The coach's version fits `phone_recording:read:admin`, described as "View all users' recording information." That scope lists the same four APIs and adds two more, Get call recordings and Get meeting recordings.